`client.Beta.Agents` and `$client->beta->agents` are two spellings of the route to agents in Claude Managed Agents, which Anthropic's SDKs support in beta. The capitalized, dotted form belongs to the Go SDK:

```go
client.Beta.Agents
```

The lowercase form with arrows belongs to the PHP SDK:

```php
$client->beta->agents
```